**What to have ready before evaluating Claude Code automatically**

Can your CI run Claude Code without a person interacting with it, and is there an API key with budget set aside for eval runs? Those two items cover the infrastructure. The repository side also needs a CLAUDE.md, the file that helps steer the agent, along with the feedback loop from Stage 4: Test of Claude Academy's AI-native SDLC playbook. With all four in place, a team can start the practice called continuous evals in CI.